**Trimming boilerplate:** I assemble `OpenTelemetrySdk` by hand in Java for tracing Anthropic SDK calls. So far the builder has only `.setTracerProvider(...)`. Is that the complete setup?

**Answer:** One step is missing. When OpenTelemetry for Java is built in code, it registers no propagator, the component that writes trace context into request headers. The tracing setup for the Anthropic Java SDK therefore adds the W3C trace context propagator explicitly, wrapped in `ContextPropagators.create(...)`:

```java
OpenTelemetrySdk.builder()
    .setTracerProvider(tracerProvider)
    .setPropagators(ContextPropagators.create(W3CTraceContextPropagator.getInstance()))
    .buildAndRegisterGlobal();
```

Setting a tracer provider does not supply a propagator, so both lines belong in the builder. Run this registration before the first Anthropic SDK call that should be traced.